Diego, a research engineer, keeps receiving sets of datasets from several sequencing platforms and would like one call that takes them all and hands back a merged result. The scvi-tools skill's sysVI reference, in the bio-research plugin of anthropics/knowledge-work-plugins, provides a complete pipeline function named `integrate_cross_system`. It takes a dictionary of `{system_name: AnnData}` and returns the integrated AnnData along with the trained model.

```python
adatas = {
    "10x_v3": sc.read_h5ad("10x_v3_data.h5ad"),
    "Smart-seq2": sc.read_h5ad("smartseq_data.h5ad"),
    "Drop-seq": sc.read_h5ad("dropseq_data.h5ad")
}

adata_integrated, model = integrate_cross_system(adatas)
```

Called this way, it uses its defaults: `system_key="system"` for the system annotation, `batch_key="batch"` for within-system batches, `cell_type_key="cell_type"` for optional cell type labels, `n_top_genes=4000` for the number of highly variable genes and `n_latent=30` for latent dimensions. Diego overrides any of these when his column names or settings differ.